**My allow-everything server runs fine on my machine. How do I prove Anthropic can actually reach it for Inference hooks?**

Two steps get you a first round trip with Inference hooks, a Claude Enterprise feature in which Anthropic asks your server for allow or deny verdicts. First, expose the server at a public `https://` URL. One way is to put it behind a TLS-terminating reverse proxy on a host you control; a reverse-tunnel service won't work. Second, ask your administrator to set that URL as the endpoint and run **Test connection**. The test result reports the verdict your server returned, so a server that replies `{"action": "allow"}` shows an allow verdict there.